**Three gates in a Google Cloud organization: identity, network and keys**

A Google Cloud organization can block customer-owned storage for Enterprise Frontier Safeguards (EFS, in beta) in several places. Three of them are worth examining in turn.

**Identity.** Domain-restricted sharing permits IAM grants only to the organization's members. Where it's on, eight accounts need allowing. Seven belong to Anthropic and end in `@anthropic-storage-us.iam.gserviceaccount.com`:

- `anthropic-efs-ingest`
- `anthropic-efs-read`
- `anthropic-efs-maintenance`
- `anthropic-efs-media-erasure`
- `anthropic-efs-verify`
- `anthropic-efs-transcripts`
- `anthropic-efs-review`

The eighth is the project's Cloud Storage service agent, `service-<project number>@gs-project-accounts.iam.gserviceaccount.com`. A policy entry begins with `serviceAccount:`, for example `serviceAccount:anthropic-efs-verify@anthropic-storage-us.iam.gserviceaccount.com`. All eight go into `constraints/iam.managed.allowedPolicyMembers`, which lists single accounts, when it applies to the project. `constraints/iam.allowedPolicyMemberDomains` understands only whole organizations. One of the two ways past it is to enforce the managed constraint on the project, with your organization and the eight accounts, and then override the domain constraint.

**Network and deny rules.** A VPC Service Controls perimeter needs an ingress rule that lets Anthropic's accounts reach `storage.googleapis.com` from any source. Neither IP filtering nor an IAM deny policy may cover those accounts.

**Keys.** The Terraform setup file creates an `HSM` Cloud KMS key to encrypt the bucket, and the service agent named above is the account that uses it. The setup depends on `constraints/cloudkms.allowedProtectionLevels` permitting `HSM` and on `constraints/gcp.restrictCmekCryptoKeyProjects` permitting the bucket's project.